**Which tools does the Linear connector for Claude have for issues?**

Eight of the tools that the Linear connector lists in the Claude marketplace concern issues. Five are for the issues themselves: `get_issue`, `list_issues`, `create_issue`, `update_issue` and `list_my_issues`. Two more deal with issue statuses, `list_issue_statuses` and `get_issue_status`, and one deals with labels, `list_issue_labels`. Among these eight, the tools named for creating or changing something are `create_issue` and `update_issue`; the status and label tools are named as list or get operations.